Deep into a four-hour debugging session in Claude Code, Lena worries that her conversation has grown too large and that the next request will bounce repeatedly.

A request can be rejected when its input plus `max_tokens` goes over the context limit. An identical re-send would be rejected again, so Claude Code lowers `max_tokens` and tries once more. It gives up on retrying and compacts the conversation in two situations: no smaller value could fit, as when the conversation alone almost fills the context window, or a retry cannot bring `max_tokens` down any more.

Lena's version affects this. Before v2.1.218, Claude Code could keep re-sending a reduced request that still did not fit, for instance when the extended thinking budget was larger than the remaining context, until its retries were used up.